A postdoc reanalyzing a published yeast experiment starts pulling the raw reads, and the transfers keep failing. She is using the nextflow-development skill from the bio-research plugin in the anthropics/knowledge-work-plugins repository, whose `sra_geo_fetch.py download` command takes FASTQ files from ENA because ENA is faster than SRA.

The skill's GEO/SRA data acquisition reference covers this case. When ENA downloads fail, it says the data may need to be fetched directly from SRA, NCBI's archive of sequencing runs. That route uses SRA tools, which she installs in a conda environment of their own from the bioconda channel:

```bash
conda create -n sra_tools -c bioconda sra-tools
```

The environment is named `sra_tools` and the package is `sra-tools`. Once it exists, she can run the SRA download commands, `prefetch` and `fasterq-dump`, inside it with `conda run -n sra_tools`.